**Adspirer Social Ads: An Overview**

Adspirer Social Ads is a plugin in the Claude marketplace, made by Adspirer. It lets a person run Meta Ads, meaning advertising on Facebook and Instagram, and TikTok Ads from inside Claude. The connection to those platforms goes through Adspirer's hosted Social Ads MCP (Model Context Protocol) server. The marketplace files the plugin under three categories, Marketing, APIs and Finances, and gives its developer tier as Verified. That label means Anthropic has verified the identity of the developer.

The plugin's listing describes two broad kinds of work. The first is analysis. According to the listing, the plugin reports on spend, ROAS (return on ad spend), CPA (cost per acquisition) and CTR (click-through rate). It can also catch creative fatigue, analyze audiences and placements, find wasted spend, research competitor ads and read lead-form submissions.

Campaign building is the second kind, and its range differs by platform. On Meta, the plugin can build image, video, carousel and Advantage+ catalog campaigns. On TikTok, it builds video campaigns. Two controls apply to this work: new campaigns are created in a paused state, and every change to spend needs the user's approval.

Six skills are packaged with the plugin:

- `adspirer-paid-social`
- `adspirer-social-ad-creative`
- `adspirer-social-ads-optimization`
- `adspirer-social-ads-performance`
- `adspirer-social-ads-tools`
- `adspirer-social-campaign-launch`

Their names correspond to planning, ad creative, optimization, performance analysis, tool use and campaign launch.